When a setting matches Anthropic's recommendation, its control reads Passed, and when it differs, the control reads Failed and comes with why it matters and where to change it. A control still waiting on a person's confirmation is marked Not attested, while one that is only reported, with no judgment, is marked Shown for information. These four labels are the control statuses in the security center of Claude Enterprise.